**`sessionTitle`, `additionalContext`, and `suppressOriginalPrompt`**

These three fields can appear in the JSON output of a Claude Code `UserPromptSubmit` hook. `sessionTitle` sets the session's title, useful for naming sessions automatically from prompt content. `additionalContext` is a string added to Claude's context alongside the submitted prompt. `suppressOriginalPrompt`, when `true` and the hook blocks the prompt, omits the prompt text from the block message; the prompt can still appear in local files such as the session transcript.

```json
{
  "hookSpecificOutput": {
    "hookEventName": "UserPromptSubmit",
    "additionalContext": "My additional context here",
    "sessionTitle": "My session title"
  }
}
```